`multiagent` gathers three Claude Managed Agents features under a single key of the agent object: subagents, dynamic workflows and the advisor. Its value is an object, and it appears at the top level of the agent definition, beside fields such as `model`, `system` and `tools`. The field is optional. An agent, meaning the persisted and versioned configuration that sessions start from, is valid with only `name` and `model`, and `multiagent` is added when one of those three features is wanted.